A restaurant point-of-sale startup keeps a wiki page of recommended app versions. After the company set up its own encryption key on Claude Enterprise, a developer entered 1.260916 as the minimum for every phone, Android included, so that chat search text would stay out of web addresses.

That number belongs to Claude for iOS. For Claude for Android the cutoff is 1.261123. Chat search in Android versions earlier than 1.261123 sends the typed terms in the request URL, where they might be recorded in logs outside the organization's customer-managed encryption key (CMEK).

The wiki's Android row should read 1.261123 or later, since updating to that version keeps chat search terms out of the URL. The page should add one caution: the search panel in the mobile apps' side menu, like other boxes that look up projects, artifacts, or members by name, sends typed terms in the request URL.